**Q: I've run evaluations on public models for years and now want to test unreleased Claude models. Will the External Researcher Access Program get me in?**

It won't. Anthropic's External Researcher Access Program provides free API credits for the standard model suite only, and it does not extend access to non-standard, nonpublic or experimental models. Anthropic sets this limit to keep the free, high-volume program sustainable, and to balance support for research against the safety and integrity of its systems. Access to nonpublic or non-standard models is reserved for a very limited number of pre-deployment testing partnerships, which are not part of the program. Anthropic says it continually evaluates its offerings and may consider expanding access to additional models in the future.